**After a customer approved with `offline_access` added, the connection ID in the response didn't match the one in our database. Bug?**

That's expected. Linked billing, in beta on Claude Platform, records a customer's approval as a connection between their Claude organization and one of your user profiles. An approval whose scopes differ from the connection's current scopes replaces that connection. Going from `billing:attribution` to `billing:attribution offline_access` is such a change.

During the code exchange, the earlier connection ends, and so do its OAuth tokens. A new connection is made under a new ID. Overwrite your record with the new connection ID and the new OAuth tokens. Also handle a 5xx from this exchange: the earlier connection might already have ended by then.